**Q: We run NetSuite, and as I read it the `data-consolidate` skill leaves the ERP's records untouched even after we approve corrections. True?**

True. The `data-consolidate` skill in Anthropic's Claude for Manufacturing plugin writes nothing back to any system of record. That covers the ERP it reads, whether Oracle NetSuite or Infor M3, as well as a connected maintenance system. In the skill's own words, "It reads, joins, and hands back files." Step 8 of its workflow emits two of them: the consolidated dataset, a workbook joining the plant's exports and connector data, and the data quality report, which explains the records that failed to match.